**Q: Claude SDK error: the fallback state's index is out of bounds. I have two clients with different backup model lists. Related?**

Yes. In client-side fallback, the beta SDK middleware on Claude Platform that retries a refused request on the models you list, the state object records which model answered. The out-of-bounds error means that this state was shared with a middleware whose fallback list is longer than the one now using it.

Give each client a separate state object. This fits with the other rule about state: reuse the same object across the requests of one conversation, and don't hand it from one client to another.